**Q: There used to be an "Organization skills" tab in our Claude admin area, and now I can't see it. Is something broken?**

A missing tab is expected in some cases. On Claude Team and Enterprise plans, the **Organization skills** tab of **Plugins & skills** in **Organization settings** holds skills your organization uploaded that haven't moved into the **Inventory** tab yet. It appears only while your organization has some of those skills, so with none waiting there is no tab to show. Look in the **Inventory** tab, which lists the skills and plugins your organization governs in one table. Choosing **Add filter** and then **Type** there narrows the table to skills only.